**For a test fixture that fakes a Managed Agents stream with previews: does the full `agent.message` come before or after `span.model_request_end`?**

Before. On a normal turn in Claude Managed Agents (beta), with live previews of `agent.message` enabled on the connection, the order is fixed:

1. `session.status_running`
2. `span.model_request_start`
3. `event_start`
4. the `event_delta` events
5. the buffered `agent.message`
6. `span.model_request_end`

The two span events mark the start and completion of model inference, and the preview sits between them together with the final message. Add a second fixture for turns that error or are interrupted: there the buffered `agent.message` may never arrive, although `span.model_request_end` still does.